Three kinds of successful output are possible from the user search tool in the Python MCP Server Implementation Guide (mcp-builder skill, `anthropics/skills`). Zero matches produce `f"No users found matching '{params.query}'"`. A Markdown request produces a heading, a "Found {total} users (showing {n})" line, and a `## name (id)` heading for each user. A JSON request produces machine-readable output with four keys. The `response_format` parameter picks between the last two inside the tool `example_search_users`, whose JSON branch reads:

```python
import json
response = {
    "total": total,
    "count": len(users),
    "offset": params.offset,
    "users": users
}
return json.dumps(response, indent=2)
```